`auto` is the permission policy under which the server determines whether to allow a tool call, deny it or ask you. In Claude Managed Agents (beta) on Amazon Bedrock, it is also what gets applied when a request omits the policy for an agent toolset or an MCP toolset. If `auto` isn't available, the toolset gets `always_ask` instead, and each of its calls then waits for your approval. This default on Amazon Bedrock is stated for those two kinds of toolset.